**Q: I gave my Claude agent a handful of tools, but it seems to just fire off actions and assume they worked. What am I missing?**

You are probably missing environment inspection, a concept that often gets overlooked when people build AI agents with Claude. Environment inspection means giving Claude a way to observe and understand the results of its own actions. Claude operates blindly: it has no view of what changed unless your agent shows it. A tool that acts on the world is therefore only half of the design. Claude also needs a way to see the outcome, such as a screenshot, a file's contents or an API response, in order to work effectively.